After a long outage of the endpoint that publishes her issuer's signing keys, Nadia gets it working again but sees that Anthropic is still not fetching from it.

She should check `jwks_polling_disabled_at` on the issuer in the Anthropic Terraform provider's `anthropic_federation_issuers` data source. If it is set, Anthropic's JWKS poller, which fetches the JSON Web Key Set, has paused polling for that issuer after repeated fetch failures.

Once the upstream JWKS endpoint is fixed, polling is re-enabled by sending this via the issuer update endpoint (POST):

```
jwks_polling_disabled: false
```

Who may send it depends on the rules the issuer backs. An OAuth caller cannot send it when the issuer backs a rule with any scope other than `workspace:developer` or `workspace:inference`. In that case Nadia has to use a Console session.